**How can my page react when someone enters or leaves a meeting embedded with Zoom's Client View?**

Subscribe to the user events. The Zoom Meeting SDK Web Client View delivers events through `ZoomMtg.inMeetingServiceListener`, which takes the event name and a callback that receives a `data` argument. There are four user events. `onUserJoin` fires when a user joins, with data that includes `userId` and `userName`. `onUserLeave` covers departures, `onUserUpdate` reports a user being updated, and `onUserIsInWaitingRoom` reports a user in the waiting room.

```javascript
ZoomMtg.inMeetingServiceListener('onUserJoin', (data) => {
  console.log('User joined:', data);
});

ZoomMtg.inMeetingServiceListener('onUserLeave', (data) => {
  console.log('User left:', data);
});
```